**Pointing Claude at an MCP App under development**

Once the server behind an MCP App, an interactive UI built on the Model Context Protocol, has a public URL such as `https://random-name.trycloudflare.com/mcp`, Claude has to be told about it. The URL, including its `/mcp` ending, is added as a custom connector. The route starts at your profile and continues through **Settings** and **Connectors** to **Add custom connector**. Every Claude plan offers this, though the Free plan allows a single custom connector.